Your server sits in the middle when agent sessions in self-hosted Claude Managed Agents are reviewed for risky behavior. It passes a new or changed session, along with the agent's setup, to Claude Haiku 5.5 and receives findings in return. Next, provided that automatic pause is on, the server pauses agents with several high-risk sessions. Delivering results and alerts to your team comes last. Those four steps among three participants (team, server, and Claude) make up a risk detection check.